Devon administers Claude for an engineering company and wants a one-line headline for each skill on a weekly slide. He has been digging through nested product breakdowns to find a few simple numbers.

Each row returned by the Claude API's Get Skill Usage endpoint, `GET /v1/organizations/analytics/skills`, already has three numeric counts at its top level, outside the per-product objects:

```json
{
  "distinct_user_count": 0,
  "enable_count": 0,
  "invocation_count": 0
}
```

Devon can read `distinct_user_count`, `enable_count` and `invocation_count` straight from every entry in the `data` array, next to `skill_name`. The data typically lags by one day and may be revised by a few percent over the following days, so a slide built early can shift slightly. Access requires a Claude Enterprise plan and a key with the `read:analytics` scope.